Belonging to a project in the new projects experience is what lets a Claude Code cloud session be returned by Anthropic's Compliance API. Without that, the local and remote session endpoints both skip it. Every run of a Claude Code cloud scheduled task counts as a cloud session, so these runs are usually absent for the same reason. For a run that does sit in such a project (coverage of the new projects experience is in beta), look to the `project_ids[]` filter.